An organization on Claude Enterprise that wants existing personal Claude accounts on its domain closed, with each person bringing what they can into the Enterprise workspace, is looking for domain claiming. One that wants to leave Claude accounts in place, and just stop accounts outside the Enterprise from connecting supported services like Slack or Gmail with verified-domain addresses, needs the setting "Restrict verified-domain connectors to your enterprise."